**Improving the first draft from Claude Cowork**

*My Cowork prototype came out okay, but it doesn't feel like ours, and reviewing every screen equally takes ages. Any tricks?*

Two practices address those problems. For the feel, drop an example you like into the working folder that Claude Cowork reads from, and Cowork matches its structure and voice. For the review, add this line to your prompt:

```
flag anything you're not confident about
```

Cowork's flags then show you where to look first when you go through the draft.